Mei analyses trade-press coverage for a furniture maker. She wants Claude on Amazon Bedrock to return the subjects of each article as a list, and she is unsure how to ask for that without writing formal JSON schema syntax.

With flexible extraction, a generic tool named `to_json` accepts any object, and the prompt describes the fields. Each field is written as a name, a type and a comment that explains it:

```
"topics": List[str] # List of topics mentioned in the article
```

Here `"topics"` is the name, `List[str]` is the type, a list of strings, and the text after `#` says what belongs in the field. A single text value follows the same pattern, as in `"author": str # author of the article`. Mei puts these lines after the sentence "When you call to_json, pass in the following structure:" in her prompt.